**Code review turned up `claude-sonnet-5-5` in a service nobody has touched lately. Do we need to drop everything and swap it?**

There's no emergency, but put the move on your list. Claude Sonnet 5.5 is a legacy model that is still available, so the service can keep calling `claude-sonnet-5-5` for now. Developers still on it should consider migrating to Claude Sonnet 5.6, which is the current Sonnet model.

For scheduling, two dates matter. Claude Sonnet 5.5 was released on September 28, 2026, and its retirement will come no sooner than September 28, 2027, one year later. Read that second date as the earliest possible retirement rather than a fixed shutdown day.